Branch managers in a city library system keep emailing one developer: switch Claude off here, give it different directions there. Each request means opening another Slack channel's page in claude.ai. The Claude Tag API, a beta for Claude Enterprise organizations, replaces that manual editing. It changes Claude Tag settings, which control whether Claude is on in Slack and how it behaves, such as its instructions and model.

It fits four needs:

* Turning Claude on or off in one channel
* Giving a workspace's channels the same behavior
* Approving each channel before Claude answers there
* Keeping Slack configuration in a repository

Two cases call for something else. If the library already uses Terraform, it should manage Claude Tag with Terraform. And where a branch should simply follow its workspace and the organization's Slack defaults, the developer leaves that setting alone, because channels inherit by default.